Someone browsing the Claude marketplace for a way to automate workflows and link business applications will find an entry with the tagline "Automate workflows and connect your business apps." That entry sits among the marketplace's plugins, and it offers an "Add to Claude" option. Its name is Workato, and its address is claude.com/marketplace/plugins/workato.